Suppose you want to print the plugins listed on a Claude Tag Bundle, the object that gives Claude tools in Slack. With the Anthropic Python SDK, a Claude Enterprise organization creates a client, passes the Bundle ID, and loops over `result.plugin_ids`:

```python
client = anthropic.Anthropic()

bundle_id = "capp_011CZkZjLP1cWxj5EtMmdgbq"
result = client.beta.organization.claude_tag.bundles.plugins.retrieve(bundle_id)

for plugin_id in result.plugin_ids:
    print(plugin_id)
```

The call doing the work is the `retrieve` method under `claude_tag.bundles.plugins`, part of the Claude Tag API beta.